**Breaking changes in Go SDK 1.0.0 and 0.2.0-beta.1**

Version 1.0.0 of the Anthropic Go SDK (`anthropic-sdk-go`), released 2025-05-21, included two breaking client changes: it renamed the variant constructors and removed "is present". An earlier breaking release, version 0.2.0-beta.1 from 2025-03-25, performed the migration to v2. Go code that predates either release was affected by its changes.